**Linked billing: three blind spots for the app**

Linked billing, a beta part of Claude Platform OAuth, lets an app bill Claude API requests to a customer's Claude organization. It also hides three things from that app. Anthropic sends no notice when the customer unlinks. The customer's spend cap for the app, and the portion already used, stay invisible. Anthropic's emails to the customer carry no guarantee of being sent or delivered. For each of these gaps, the product team should settle what its own product tells customers.